The Avanquest PDF API Extension, which gives Claude Desktop access to the Avanquest PDF API, has analysis and extraction tools in addition to its converters and page editing tools. They include these four:

```
pdf_analyze_tag
pdf_insight
pdf_document_extract
pdf_ocr
```

OCR stands for optical character recognition. The plugin's Claude marketplace listing separately describes its features as including "advanced analysis of tags, forms, signatures, and attachments."